`mcpOAuthValidate` is the method name that both the Java and PHP SDKs use to validate an `mcp_oauth` credential, an OAuth credential for an MCP server kept in a Claude Managed Agents vault (beta). It helps diagnose a failed token refresh. The path to the method differs by language, and Rust and C# spell the name differently:

```
Java: client.beta().vaults().credentials().mcpOAuthValidate(...)
PHP:  $client->beta->vaults->credentials->mcpOAuthValidate(...)
Rust: client.beta().vaults().credentials().mcp_oauth_validate(...)
C#:   client.Beta.Vaults.Credentials.McpOAuthValidate(...)
```